**Q: I've run feedback programs for years, and summaries usually lose the trail back to the original comments. How did Sourcegraph find that with Claude?**

Sourcegraph's Open Source Community Manager, Justin Dorfman, said the company kept both the overview and the trail. In Anthropic's case study on Sourcegraph's use of Claude for Work, he said: "With Claude, we can condense data down to make sure we're not missing anything. It gives our teams a high-level view while still allowing us to link directly to specific feedback sources." He added that this "makes our work more strategic and enables our teams to create higher impact work." This is Dorfman's account of his company's experience, and the model version he named when discussing next steps was Claude 3.5 Sonnet.